# Worked example: following a nightly scheduled deployment

A team runs a report agent every night through a scheduled deployment in Claude Managed Agents, and it monitors the deployment with webhooks (beta, header `managed-agents-2026-04-01`). Here is what its endpoint receives over several days.

**Setup.** Creating the deployment produces `deployment.created`. Moving the schedule to a later hour produces `deployment.updated`. An engineer then triggers a manual run as a test, and no `deployment_run` event arrives, because only scheduled runs emit them.

**Night one.** The endpoint gets `deployment_run.started`, then `deployment_run.succeeded`. Both have the same `data.id`, the run ID, so the handler pairs them. Success here means that the run created its session. It says nothing about whether the report is complete. To follow the work, the team fetches the deployment run, reads its `session_id`, and watches session events.

**Night two.** A rate limit is hit. Rate limits count as recoverable failures, so the deployment is not paused.

**Night three.** Someone has archived the environment that the deployment relies on. The run starts but creates no session, so `deployment_run.failed` arrives with the same `data.id` as that night's `deployment_run.started`. The handler fetches the deployment run to read the error details. An archived environment is an unrecoverable error, as an archived subagent would be, so the deployment pauses automatically and `deployment.paused` is delivered. A pause that the team requests sends that same event.

**Recovery.** After the team fixes the cause and unpauses, `deployment.unpaused` confirms that the schedule has resumed.

**Retirement.** Archiving the deployment sends `deployment.archived`, and permanent removal sends `deployment.deleted`.